`/channel-report` is a command in Windsor.ai for YouTube & Video, a Claude marketplace plugin made by Windsor.ai. It produces a YouTube channel report containing views, watch time, subscribers gained and lost, and the top videos of the last 30 days. The command is written as follows:

```
/channel-report
```